A gateway that receives `Z%C3%BCrich` from Claude Desktop on 3P is seeing the usage tag value `Zürich`, since Claude Desktop percent-encodes anything outside printable ASCII. The name of that request header is stricter: at most 64 characters, only letters, digits, hyphens, and underscores, and any other character, such as a dot, makes Claude Desktop ignore the whole tag. The name should also not be a credential-carrying header. Both rules concern the `header` field of usage tags (beta), supported from Claude Desktop 19.28495.1.